A developer who needs the formal requirements that a client or server must meet reads the MCP Specification. Someone who wants the protocol already implemented for a given programming language picks one of the MCP SDKs. Tooling for building servers and clients comes from the MCP development tools, the MCP Inspector among them, and examples of servers live in the MCP Reference Server Implementations at github.com/modelcontextprotocol/servers. Together, these four projects form the scope of the Model Context Protocol (MCP).